Mac users who manage software with Homebrew can get Anthropic's command-line tool for Claude Platform from the `anthropics/tap` tap:

```bash
brew install anthropics/tap/ant
```

An install script fetched with curl covers more systems: Linux, Windows Subsystem for Linux (WSL) and macOS as well.

```bash
curl -fsSL https://platform.claude.com/install/ant.sh | sh
```

Either route installs the same tool, the `ant` CLI.